**I'm renaming my MCP server from "my-tools" to "inventory" in our Managed Agents agent config. Anything else need to change?**

Yes, update the `tools` array too. In Claude Managed Agents, an `mcp_toolset` entry finds its server by name rather than by URL, so its `mcp_server_name` repeats the `name` given in `mcp_servers`. After the rename, both strings should read `"inventory"`. In a TypeScript `client.beta.agents.create` call, the matching parts are:

```typescript
mcp_servers: [
  { type: "url", name: "inventory", url: "https://my-mcp-server.example.com/sse" },
],
tools: [
  { type: "mcp_toolset", mcp_server_name: "inventory" },
],
```

The URL is written once, in the `mcp_servers` entry. Neither entry contains credentials, which live in a vault that the session attaches with `vault_ids`.